# `USE_BUILTIN_RIPGREP` in Claude Code

`USE_BUILTIN_RIPGREP=0` makes Claude Code use a system copy of ripgrep instead of the copy it ships with. Normally the setting is unnecessary, since the bundled ripgrep means there is nothing to install. On Alpine/musl systems, however, the bundled binary can fail, leaving Claude unable to find files or search returning nothing. The fix has two parts. First install ripgrep on the system:

```bash
apk add ripgrep
```

Then set:

```
USE_BUILTIN_RIPGREP=0
```